A developer of a homework feedback tool uploads a file through the Files API, opens the Claude Console, and cannot see it. Files are scoped to a workspace, one of the divisions of an organization's API usage, so a likely cause is that the Console has a different workspace selected.

The `anthropic-workspace-id` header on the Claude API response leads to the right place. Its value is an ID such as `wrkspc_01JwQvzr7rXLA5AGx3HKfFUJ`. First, the developer opens the Workspaces page at `platform.claude.com/settings/workspaces` and finds the name of the workspace with that value in the **ID** column. Next, on the Files page at `platform.claude.com/files`, the developer selects that name in the workspace picker. The same two steps, a name lookup followed by a picker selection, also locate a request's other resources, such as sessions, message batches and skills.